A `WorktreeCreate` hook, which replaces Claude Code's default git worktree creation, is expected to print the directory it created. If it prints something else, Claude Code may be unable to enter the worktree at startup. The same failure can occur when the directory was deleted after setup. Either way, Claude Code prints an error that names the path and exits with code 1.